**Q: I tweaked a file in `policy/` in the claude-quickstarts `openshell-policy/` demo, and now `make check` complains that things changed. What did I break?**

Nothing is broken; the signed copy is out of date. `make keys` copies the demo's ceiling, the signed boundary that a policy must be proved to stay inside, to `state/demo/` and signs it with a local key. `make check` then proves the `hello` profile inside that ceiling, using `openshell-prover`, which ships with OpenShell and must be on PATH. Editing `policy/` or `agentpolicy.yaml` afterward leaves the copy stale, so `make check` or `make sign` fails with `policy/ or agentpolicy.yaml changed since 'make keys' copied it`. After a `policy/` change, `agentpolicy check` or the dispatcher can also call the ceiling `not signed` or changed. Run `make keys` again. In production, the policy owner does the re-signing.